Netflix's platform team built an analysis agent that processes logs from hundreds of builds across different sources. Changes there affect thousands of applications, so what matters is finding the issues that recur across many of them. Multiagent orchestration in Claude Managed Agents, where a lead agent delegates pieces of a job to specialists, lets the Netflix agent analyze batches in parallel and surface only the patterns worth acting on, according to Anthropic's May 19, 2026 announcement.